**The `anthropic-version` header on Revoke API Key**

`anthropic-version` is an optional string header accepted by the Claude API's Revoke API Key endpoint, `POST /v1/organizations/api_keys/{api_key_id}/revoke`, which permanently turns off an API key with no undo. Because the header is optional, a revoke request may leave it out. The endpoint's example curl request includes it with the value `2026-10-21`:

```bash
-H 'anthropic-version: 2026-10-21'
```